Bringing on a new client can involve collecting their details, recording them in another app and getting an agreement signed. The Paperform plugin for Claude covers all three in one skill: it creates an intake form, a workflow that records each new client in another app, and an agreement sent for signature, working across Paperform, Stepper and Papersign. That skill is named client-onboarding.